**A session in our self-hosted Claude Managed Agents install crashed with an error, and its volume vanished a few minutes later. I thought only archiving frees storage?**

Archiving is one trigger, and two other events on a session have the same effect on Kubernetes. When an error ends a session, the dispatcher (the component that polls the server and runs a sandbox pod per session) usually deletes the `/workspace` volume within about 5 minutes, which matches what you saw. Deleting a session frees its volume as well, usually within 20 minutes.

The cleanup depends on a working connection. For as long as the dispatcher can't reach your server, or the server refuses the dispatcher's environment key, it frees no volumes at all.